A spend alert built on the Claude Admin API's legacy `cost_report` sees nothing after the last UTC midnight, because that report works in whole days. Priority Tier costs are missing from it too, which sets it apart from `usage_report/messages`. For an alert on the current day's cost, the one option has data that is complete as far as the response's `data_refreshed_at` and no further: the beta endpoint `GET /v1/organizations/analytics/cost`.